The owner of a small agency has hundreds of social captions to approve each month and asks how much she can hand to an AI tool while still trusting the result. Nicole Judson, Influencer Marketing Manager at Miro, answered a similar question from Anthropic about Claude Cowork. Her trust in the output, she said, comes from knowing she has built in a high level of specificity and that humans never leave the loop. "Cowork handles the volume, but every high-stakes call still comes to me," she said. In her Influencer Content Reviewer, that specificity came from the event brief, which covered what creators should cover, how to reference products, naming conventions and what was off-limits before the announcement. She still stepped in on anything requiring creative judgment, such as whether a script sounded authentic to the creator's voice.